A QA engineer, Ingrid, is testing a tool that erases files from Claude projects. She does not want her tests to destroy real documents, so she is building a stub server and needs to know what a successful reply looks like.

The tool calls the Compliance API's Delete project document endpoint in the Claude API, which permanently hard-deletes a project document. A successful call returns status 200 and a JSON object with three fields, `id`, `claude_project_document_id` and `type`:

```json
{
  "id": "id",
  "claude_project_document_id": "claude_project_document_id",
  "type": "claude_project_document_deleted"
}
```

Ingrid's stub returns this shape. She puts the same document ID in both ID fields, because `id` always has the same value as `claude_project_document_id`. Her assertions read `claude_project_document_id`, since `id` is deprecated.